**Few-shot example with retrieved docs gets rejected**

*To show Claude the answer style I want, I added a sample exchange to my Messages API request. The sample assistant reply includes a `search_result` block. Now the call fails. Is my block malformed?*

The block may be fine, but its role is wrong. The Claude API accepts `search_result` blocks (passages of your own content, labeled with a source and title) only in user messages, and it rejects any assistant message that carries one. Two placements are valid: directly in a user message's `content` array, or nested in a `tool_result` block, which is also sent under the `user` role. Move the search result into the user half of your sample exchange and remove it from the assistant half.